# Questions and answers: when Claude Code configuration takes effect

These answers describe changes that Claude Code 2.1.326 shipped on November 16, 2026.

*I never picked a permission mode. Why did my VS Code session open in auto mode?*

Sessions in the terminal and in VS Code with no mode set were changed to start in auto mode when the organization's policy hasn't loaded. Before this release they started in Manual mode.

*Can that starting mode change by itself?*

It can. A session that started in auto by default adopted the server-managed `defaultMode` once settings loaded. It switched to Manual when two conditions held together: settings failed with no stored copy, and policy failed or required Manual.

*An administrator added `managed-mcp.json` while my session was open. Is it in force?*

Possibly in part. The release let a file added mid-session apply at the next check, but it isn't guaranteed to apply in full until open sessions are restarted.

*Does `claude mcp serve` read my list of excluded commands?*

No. It was changed to ignore `sandbox.excludedCommands`, so entries in that setting do nothing for Claude Code started this way:

```bash
claude mcp serve
```

*My hook didn't change, yet calls are now blocked. What happened?*

Look at what the hook prints. The output `"decision": "block"` was made to hold in more cases than before. A hook that prints it on every run may therefore begin blocking calls, and it should be edited to print the block only when one is intended.